Inside the pod of an airport-lounge concierge bot on Azure Kubernetes Service (AKS), a new hire spots a token file and asks why the code doesn't simply send it to Claude. The team federated its Microsoft Entra tenant with the Claude API and uses Entra Workload Identity.

The file at `AZURE_FEDERATED_TOKEN_FILE` holds a token projected by Kubernetes and signed by the cluster's OIDC issuer, not by Entra. On the Entra path of Workload Identity Federation, the pod therefore makes two hops:

1. It sends the projected token to Entra's token endpoint as a federated `client_credentials` assertion and receives an Entra access token.
2. It exchanges that Entra token at Anthropic's `POST /v1/oauth/token` for an `sk-ant-oat01-...` access token.

Presenting the projected token directly is a separate setup, in which the AKS cluster's OIDC issuer is registered with Anthropic instead of the Entra tenant.